After a week of teammates tweaking permissions by hand, a platform lead wants to know whether one agent's sandbox still matches the rules checked into the repository. The claude-quickstarts NVIDIA OpenShell demo answers this with `openshell-prover`, a tool installed with OpenShell. It checks that one policy allows nothing that a second policy, called the boundary, does not. To detect drift, the session's copy of `policy.yaml` serves as the boundary, with its `SESSION_ID` and `ENVIRONMENT_ID` placeholders filled in:

```sh
sed -e "s/SESSION_ID/$session/" -e "s/ENVIRONMENT_ID/$environment/" policy.yaml > boundary.yaml
openshell sandbox get "$sandbox" --policy-only > sandbox.yaml
openshell-prover check sandbox.yaml --boundary boundary.yaml
```

The prover has a clear limit: it compares two policy documents and reports nothing about what the agent actually did inside the sandbox.